The tres-cost-basis skill, part of the TRES Finance plugin for Claude Code, handles the display of per-asset cost basis results in a fixed way. Once every page of the `assetBalance` query has been fetched, it tells Claude to split the rows into two groups. Group 1 contains assets whose nested `costBasis` field is not null. Group 2 contains assets where `costBasis` is null and `calculatedBalance` != 0, meaning the wallet has a balance but no cost basis was calculated. Both groups must always be shown.